A support engineer is building a lookup table that turns Claude API failures into readable messages for her Java services. The services run different SDK releases, so she needs to know when each entry appeared.

The Anthropic Java SDK added `sandbox_egress_restricted` twice over: to Admin API write methods in version 3.7.0 (2026-11-09), then to Admin API plugin methods in version 3.11.0 (2026-11-19). Version 3.12.0 (2026-11-20) added the `image_dimensions_too_large` error code. Version 3.15.0 (2026-11-30) added `api_key_requester_unconfirmed` to the Admin API and `user_profile_cleared` to workspace updates.

Bringing every service to 3.15.0 or later covers all four names. For the lookup itself, she reads `errorCode()` on `AnthropicServiceException`, which version 3.5.0 (2026-11-04) introduced, and matches the result against her table.